Someone pasted the webhook verification key into a team chat at an online chess platform, and the developer wants it replaced today. She plans to look up the old value afterward if anything breaks.

That lookup won't be possible. In Inference hooks (Claude Enterprise only), she replaces the signing secret with **Rotate secret** under **Request signing**; an organization without a secret sees **Generate secret** on the same button. Rotation takes effect immediately. The new secret is revealed a single time, the old one can no longer be retrieved, and no request is ever signed with both, so there is no overlap period.

She should store the new value the moment it appears and be ready to deploy it to her AI security server. That server must also handle the switchover, because requests signed with the previous secret can still arrive briefly after rotation.